# Choosing Spending Controls for Claude Usage Credits

On Claude Pro, Max, and Ultra plans, usage credits take over when you fully use a five-hour session limit (if you have one), your weekly limit, or, on Max and Ultra, your Fable weekly limit. Requests then run pay-as-you-go at standard API rates until you hit your monthly spend limit or your balance empties while auto-reload is off. Three controls shape that spending.

| Your goal | Control | What it does |
|---|---|---|
| A ceiling on cost | Monthly spending cap | Sets the most you will spend on usage credits each month |
| No stop from an empty balance | Auto-reload | Buys more credits when the balance drops below a threshold you choose |
| Advance warning | Usage alerts | Notify you as you near your usage credit limits |

**If you want to approve every purchase,** leave auto-reload off and accept that usage on credits ends when the balance is gone.

**If you want continuity with a boundary,** combine auto-reload with a monthly cap. Reaching the cap still ends usage on credits.

**If you work mainly on mobile,** you can buy credits and set the spend limit in the Claude mobile apps where in-app purchases are available. Auto-reload exists only on the web.

**When sizing purchases,** consider expiry. Credits bought on or after December 7, 2026 generally expire 12 months after purchase, whether they came from a one-time purchase, a usage bundle, or auto-reload, and unused amounts leave your balance then. Earlier purchases don't expire. Dates may vary in certain countries, as the Consumer Credit Terms describe.